A crossword publisher has Claude Opus 5.5 read its entire codebase by itself and would like a smaller bill at roughly the same quality. Multiagent orchestration on Claude Managed Agents fits: Opus 5.5 acts as orchestrator at `high` effort while Claude Sonnet 5.5 subagents read the parts.

On Anthropic's internal defect-search benchmark, that pairing averaged F1 0.831 for $139 USD per run. It cost 31% less than Claude Opus 5.5 alone at `medium` for about the same score, and 41% less than Opus 5.5 alone at `high` while scoring 1.9 points lower.

A costlier orchestrator did not help measurably. Over the same Sonnet 5.5 subagents, Claude Fable 5.2 (run before its release) scored 0.833 for $165 USD and Claude Fable 5.1 scored 0.825 for $172 USD, leaving Claude Opus 5.5 the least expensive of the three.